Message content from a chat or remote session is no longer returned by the Compliance API after the user deletes it, and retention can take a conversation away ahead of an export. A Claude Enterprise organization that exports only occasionally may find those conversations gone. For Claude in Chrome, the browser extension with a Claude side panel, the remedy is a regularly scheduled export.